Long-context handling, the ability to work with a large amount of input at once, is one of the strengths Anthropic names for its current Claude models, alongside reasoning and coding. Claude Fable 5.2, Claude Opus 5.6, Claude Sonnet 5.6 and Claude Haiku 5.5 each have a context window of 1M tokens and a maximum output of 128K tokens.